A long-haul driver named Curtis types a quick request from a rest stop: he wants a hotel in Springfield for tomorrow night. He doesn't say which Springfield he means, and he wonders whether he will get results right away or a question first.

The listing for the Tripadvisor plugin in the Claude marketplace gives an instruction for this case. It says the model must handle edge cases like ambiguous location names, and it uses "Springfield" as its example, by seeking clarification before executing a search. The order matters in that instruction: the clarifying question comes first and the hotel search comes after. The plugin's tools operate on specific Tripadvisor location or hotel IDs, so a search is tied to a particular place. Curtis can answer by saying which Springfield he is driving to, or include that detail from the start.